A Rust developer is skeptical. If agents write thousands of lines without ever running the compiler, won't the first build produce a flood of errors?

The run notes of Anthropic's Claude Code Migration Kit give one measured case. In Run 3, a C → Rust port on 2026-06-11, 7/7 files totalling 2,513 lines of Rust were translated compiler-blind. The Step 4 survey build showed 2 errors in round 1 and 0 in round 2. On the first Step 5/6 run, 11/11 tests passed.

The notes attach a cause to the small first round. Run 3 used the same repository as Run 2 and reused the rulebook, the set of translation rules, with the amendments made earlier. They credit that amended rulebook, saying Run 2's rule fixes translated clean the second time.